If the operator of a Model Context Protocol (MCP) server removes a tool that an application still lists in its per-tool settings, does the leftover name get the request rejected? With the beta MCP connector in the Claude Messages API, it does not. Since the tools on a server can change, the API accepts names in an `mcp_toolset`'s `configs` that don't exist on the server. Server names are treated differently: `mcp_server_name` must match a server defined in `mcp_servers`.